Server tools, such as web search, change where the answer sits in a Claude API response that uses JSON outputs (`output_config.format`, the field that sets the response's schema). Claude may write JSON or plain text around a tool call, and that material can occupy an earlier block. The JSON to parse is in the last `text` block, so code should select the final block of that type instead of the first one.